**`usage.list_cost` came back with an amount of "12". Twelve dollars? For a run that lasted seconds?**

That is twelve cents. All cost amounts returned by the Claude Managed Agents API (beta header `managed-agents-2026-04-01`), `usage.list_cost` among them, are encoded like the session budget's amount: an integer string in minor units, so cents for USD. In Python, where these cost fields need `anthropic>=0.121.0`, a small helper turns any of them into dollars:

```python
from decimal import Decimal

def usd(money) -> str:
    return f"${Decimal(money.amount) / 100:.2f}"
```

With it, an amount of "12" prints as `$0.12`. The same helper works on `session.budget.max_list_cost`, the configured cap.